**I have a working tool-use call in the Anthropic Python SDK. Which method and arguments make Claude's step-by-step notes show up?**

Those notes are progress updates, the brief remarks that Claude writes between tool calls. Their display setting is in beta on the Messages API, so the call goes through the SDK's beta namespace, `client.beta.messages.create`. Add two arguments, `thinking` and `betas`, and keep `model`, `max_tokens`, `tools` and `messages` as usual:

```python
client = anthropic.Anthropic()

response = client.beta.messages.create(
    model="claude-sonnet-5-6",
    max_tokens=16000,
    thinking={"type": "adaptive", "display": "updates"},
    betas=["thinking-display-updates-2026-08-18"],
    tools=tools,
    messages=messages,
)
```

Here `tools` and `messages` are your existing lists. The model must support progress updates, and `claude-sonnet-5-6` does. Repeat both arguments on every request in the loop, and look for the notes in the thinking blocks that have text.